# The `SDKUserMessage` type in the TypeScript Agent SDK

In the TypeScript Agent SDK (`@anthropic-ai/claude-agent-sdk`), `SDKUserMessage` is the type for user input messages. Three fields are required: `type`, which is always `"user"`; `message`, a `MessageParam` from the Anthropic SDK; and `parent_tool_use_id`, which is a `string` or `null`. The remaining eleven are optional: `uuid`, `session_id`, `agent_id`, `pasted_content`, `isSynthetic`, `shouldQuery`, `client_composed`, `tool_use_result`, `priority`, `origin` and `inline_pastes`.

The type covers more than text that a person types. An application can use it to add background information. With `shouldQuery: false`, the message is appended to the transcript and no assistant turn starts. It is held, then merged into the next user message that does trigger a turn, so the output of a command that you ran out of band can be supplied without spending a model call.

```typescript
const context: SDKUserMessage = {
  type: "user",
  message: { role: "user", content: "Lint output: 0 errors, 2 warnings" },
  parent_tool_use_id: null,
  shouldQuery: false,
};
```

Tool results travel in user messages too. When a message carries a `tool_result` block, its `tool_use_result` field holds the tool's structured output object, which is different from the text sent to the model. The field is typed `unknown` because the shape depends on which tool the matching `tool_use` block names.

Subagents also produce user messages, for example the `tool_result` for one of their own tool calls. Such a message carries `agent_id`, which identifies the subagent. That field requires Agent SDK v0.3.292 or later.